**Async browser and desktop agents in Python**

Python developers who want an async form of Claude's beta browser or computer toolset have a class for each in the Anthropic Python SDK. For an agent that works in a web browser, the name is `BetaAsyncAbstractBrowserToolset20260801`. For one that operates a desktop with screenshots, mouse and keyboard, it is `BetaAsyncAbstractComputerToolset20260801`. The SDK's Python browser toolset guide and Python computer toolset guide cover them.